**Why is `parsed_output` typed `unknown`? I'm using structured outputs in the Claude TypeScript SDK, and my schema is imported from a file and passed to `jsonSchemaOutputFormat()`.**

That's the expected type for your setup. `jsonSchemaOutputFormat()` is the helper that hands a plain JSON schema to `client.messages.parse()`, and `response.parsed_output` holds the parsed result. When the schema is imported or generated, the type of `parsed_output` is `unknown`. Automatic inference happens when you declare the schema with `as const`: TypeScript then derives the result type from the schema itself.

```typescript
import { jsonSchemaOutputFormat } from "@anthropic-ai/sdk/helpers/json-schema";

const format = jsonSchemaOutputFormat({
  type: "object",
  properties: {
    name: { type: "string" },
    demo_requested: { type: "boolean" }
  },
  required: ["name", "demo_requested"],
  additionalProperties: false
} as const);
```

Send that as `output_config: { format }`, and `response.parsed_output` is typed `{ name: string; demo_requested: boolean } | null`.